Users of a home repair app ask everything from "what size is this screw" to "why does my breaker trip when two rooms draw power." The developer wrote a keyword filter that guesses which questions are hard and adds "reason carefully first" to those prompts. The filter guesses badly.

Adaptive thinking in the Claude Messages API removes the need to guess. Thinking, which is reasoning that Claude does while working out an answer, can help with very hard tasks. With `thinking: {"type": "adaptive"}`, Claude determines when to think and how much. The app runs on Claude Opus 4.7 (`claude-opus-4-7`), which thinks only when the request sets `thinking`, so the Python SDK call includes it:

```python
import anthropic

response = anthropic.Anthropic().messages.create(
    model="claude-opus-4-7",
    max_tokens=16000,
    thinking={"type": "adaptive"},
    messages=[{"role": "user", "content": "Why does my breaker trip when two rooms draw power?"}],
)
```

A simple request can come back with no `thinking` block at all.